**Which apps support Claude's file transfers**

File transfers with connectors, a beta feature through which Claude sends files to connected apps and saves files from them, require two things of an app. It must be listed in the connectors directory, and its developer must have added file support. Custom connectors and MCP servers that you add yourself don't work. When Claude says a connector is custom or can't be confirmed, remove the connector and add it again from the connectors directory, or ask an Owner or Primary Owner in your organization to do it.